`unpinned` is one of the words that Claude Desktop on third-party (3P) can show in `main.log` for a design system plugin that doesn't appear. The fix depends on where the plugin marketplace is hosted. For a marketplace on a web server, set `manifestSha256` in the marketplace's entry. For a Git marketplace, set `ref` to the full 40-character commit, not a branch or tag:

```json
{
  "source": "github",
  "repo": "acme/brands",
  "ref": "3f9c1a7be04d52816f0c9d3e8a7b64125de0f983",
  "credentialKind": "userGit"
}
```